**Single-skill Claude Code plugins and unexpected skill names**

A skill that turns up after a marketplace install with the name of its cache directory, where the plugin's name was expected, can come from a single-skill layout with a missing field. Claude Code lets a plugin keep its one skill at the plugin root, provided there is neither a `skills/` directory nor a `skills` manifest key. The fix for the naming problem is to add `name` to the frontmatter of that root-level `SKILL.md`.